**Claude Tag replied in my Slack thread that it "hit the session rate limit." What now, and was I charged?**

Wait, then re-send your message. When Claude Tag hits the session rate limit, or is rate limited delivering a message, it has reached a throughput limit, which governs how quickly threads start and messages are delivered. Claude says so in the thread and names a short wait, usually a few seconds.

A rate-limited request doesn't spend anything. Asking an admin to raise the spend limit, the organization's monthly cap on Claude Tag usage, won't help, because that doesn't clear a rate limit. If your organization hits this often, contact your account team.